**Claude apps gateway and showing limits**

A Claude apps gateway that sets a spend limit needs no further setup for Claude Desktop to show users their limits under **Settings > Usage** and in the notice above the message box. Any other LLM gateway has to answer the usage request that Claude Desktop sends, by serving `GET /api/oauth/usage` under its base URL. Support also depends on how users authenticate.